After letting Claude script her inventory lookups, a developer at a hardware wholesaler sees missing data. Her handler was written to run the first tool call in a response and ignore anything else.

The cause lies in how programmatic tool calling works in the Claude Messages API. Claude writes a script, and the code execution tool runs it in a container. When the script calls one of her tools, the response's `stop_reason` is `"tool_use"`. Her own code runs the tool, and the result goes to the script, not to Claude, which reads only what the script prints.

The script can run tools in parallel, so one response can hold more than one tool call. Her handler should run each call and return the results, along with the container's ID. As of October 2026, `disable_parallel_tool_use`, the `tool_choice` setting that limits Claude to one call per response, isn't supported here.